Halfway through setup, a paralegal sees a checklist of systems with three different symbols and wonders which ones she can rely on. She is running `/cold-start-interview`, the setup skill of the litigation-legal plugin (GitHub repository anthropics/claude-for-legal), which tells Claude to report each integration in this form:

```
- ✓ [Integration] — connected (tested)
- ⚪ [Integration] — configured but not verified. Open your MCP settings to confirm.
- ✗ [Integration] — not found. [Feature] will fall back to [manual alternative]. [How to connect.]
```

A ✓ is allowed only after a simple MCP (Model Context Protocol) tool call, such as a list or search, returns a successful response. Configuration alone never earns it. A ⚪ is for a connection that Claude has no way to probe, and it comes with a one-line how-to. A ✗ names the manual fallback and explains how to connect.